Hana, the technical cofounder of a small travel-planning startup, has two opposite worries about getting help with her first agent. She doesn't want a quiz on features she will never use, and she doesn't want to be told that the one login-protected data source she depends on is too advanced for a first version.

The interview guide in the launch-your-agent skill, a Claude Code skill for building on Claude Managed Agents, addresses both worries with one principle: "Start from the defaults, build what the job needs."

Under that principle, the interview's job is to find what the founder's v0, the first version, actually requires beyond the default starting point. It is not meant to ask about every primitive (the configurable building blocks, such as tools or memory stores), and it is not meant to gatekeep the primitives the job genuinely needs.